The administrator-set verdict timeout of Inference hooks (Claude Enterprise only) caps how long one exchange with your AI security server, the service returning allow or deny, may last. Valid values run from 1 to 10,000ms, and the default is 5,000ms. Prompts and tool call frames are both subject to this one value, while file frames have a separate timeout. The limit spans connection setup, the TLS handshake, the request and the response together.